Choosing what happens after an IP clause review is left to the lawyer, who picks from a next-steps decision tree placed at the end of the output. The tree begins from five default branches (draft the X, escalate, get more facts, watch and wait, something else), which Claude is to adapt to the review at hand and not treat as fixed. It follows `## Outputs` in the practice profile CLAUDE.md. This closing instruction comes from ip-clause-review, a skill in the ip-legal plugin of Anthropic's claude-for-legal repository.